A documentation engineer points a read-only review agent at a repository full of Python files and Markdown pages. The agent keeps trying to list both kinds in one search, gets refused, and spends turns trying again.

His setup comes from the Claude Cookbook recipe "Build a scheduled repository reviewer", which uses the Python Claude Agent SDK. Its `PreToolUse` hook checks Read, Grep and Glob calls to confine reads to the repository. Besides root-anchored Read paths, the hook denies Glob patterns that use brace expansion, such as `**/*.{py,md}`. These refusals land in the same `denials` count in the run summary, and every denial costs retries inside the turn budget set by `max_turns`.

Because his reviews lean on brace patterns, he should adapt the hook. Instead of denying the pattern outright, it expands the braces, here into `**/*.py` and `**/*.md`, and runs the same checks on each expansion.